**Q: My grader gives each response one 0-to-1 score covering correctness, formatting and concision together. That's the cleanest way to do it, isn't it?**

Anthropic's eval health audit checklist recommends the opposite. The checklist is `references/audit.md` in the eval-audit-and-sweep skill, part of the "Picking the Right Model" workshop in the cwc-workshops GitHub repository. When a grader assesses several independent properties, it advises scoring each one as its own binary check instead of blending them into one number. Its reasoning is that separate checks are more reproducible, easier to calibrate, and make failures diagnostic: a result of {correct: yes, formatted: no, concise: yes} tells you much more than 0.6 does. If a model does the grading, the checklist also prefers a separate, independent LLM call for each property.